A warehouse shift supervisor reads messages from his team's AI on his phone between deliveries. Too often he has to scroll past long preambles and technical terms to find what he is supposed to do next.

The Dazzer plugin in the Claude plugin marketplace addresses this with its talking-with-the-person skill, which describes how output is written for its reader. The reader is named first. The answer or next action leads. Plain words are sized to the need, and jargon and padding are left out. The skill also covers giving one clear recommendation. For the supervisor, output written under these rules would open with the answer or the step to take, in ordinary language. The skill is one of seven through which the plugin adds Dazzer's rules for using its memory, which a person and their team's AI tools read from and save to.